**Asked in a team chat:** filling in our auth config for Sign in with Claude. nobody has touched the app's settings. what signing alg do I expect, and how many could it possibly be?

**Answer:** Expect ES256. Anthropic signs your app's ID tokens with ES256 until someone switches the app to RS256 in the Claude Console. The full list has two entries, ES256 and RS256, and Anthropic uses no other algorithm for these tokens. To confirm the current choice, look at **ID token signing algorithm** on the app's **Settings** tab, or read the `alg` value in a token's header. Sign in with Claude is in beta, so this behavior can change.